A tabletop-game companion app looks up rules through a community-run remote server whose maintainers add and rename tools often. The developer wants each game session to keep the same set of tools from start to finish. The app currently sends `mcp-client-2025-11-20`.

What fits is a pinned tool list, a beta capability of the MCP connector, the Claude Messages API feature that calls tools on remote Model Context Protocol servers. Whether pinning is available depends on the beta header:

| Beta header | Pinned tool lists | Images from tools |
| --- | --- | --- |
| `mcp-client-2026-11-21` | Yes | Yes, except those the API leaves out |
| `mcp-client-2026-09-15` | Yes | No |
| `mcp-client-2025-11-20` | No | No |

The app's current version offers neither capability, so it must move to one of the two 2026 headers. Either one covers pinning. The developer replaces the old name, sends just one MCP header, and picks one that the platform accepts.